Claude Opus 4.5 is listed for extended thinking on two of the three AWS routes to Claude: Amazon Bedrock (bedrock-runtime) and Claude Platform on AWS. Both give it available status through the Messages API. The remaining route, the Amazon Bedrock offering other than bedrock-runtime, names Claude Haiku 4.5 as its only model for the feature. Extended thinking is the legacy setting in which `thinking.type: "enabled"` and `budget_tokens` define a token budget for Claude's reasoning.